A novelist's research assistant app loads an author's entire back catalog into one prompt. The developer's sizing check, written for an older Claude model, allows about 750,000 words per million tokens, and he now plans to use Claude Sonnet 5.5.

That ratio is out of date. On the current Claude tokenizer, introduced with Claude Opus 4.7, 1M tokens is roughly 555k words or 2.5M Unicode characters. The figure of about 750k words in 1M tokens describes models that came before it.

For the 1M-token context window of Claude Sonnet 5.5, he should therefore plan around 555k words. A 700,000-word catalog would pass his old check, yet it is well above that estimate. If the app measures files by character count instead, 2.5M Unicode characters is the matching rough figure. Both numbers are approximations, so some margin is sensible.